A client mentioned a medical diagnosis in the last meeting, and it bears on why the estate documents need attention soon. The advisor, Elena, is about to approve a follow-up task and looks at how the draft refers to it. The estate-and-tax-brief skill, in Anthropic's Claude for Financial Advisors plugin, says a CRM task "carries only what the follow-up needs." A sensitive detail is named by its category, so the skill has Claude refer to a health matter without spelling out the specifics.

This follows a wider rule in the skill: estate, beneficiary and meeting-note data are treated as confidential, and the brief includes only what the review needs. Because Claude is told to show the full draft list of tasks before creating anything, Elena can check the wording and edit it before approving.